Reliable automation is the stated reason for running the `railway` command-line tool with JSON output when Claude Code manages Railway infrastructure. Advanced operations take a second route, a fallback to Railway's GraphQL API. This order, command line first and API as the fallback, is the CLI-first approach that the Railway plugin follows.